**Why is Anthropic's async tools tutorial all hand-written loop code?**

*Honest question. The Claude SDKs ship a tool runner, so why would the official walkthrough for async tools make me call the Messages API myself? It feels like a step backwards.*

The reason is simple: the SDK's tool runner doesn't support async tools, so a direct loop against the Messages API is the way to use them. That loop has four jobs:

- It runs a slow tool in the background.
- It answers wait calls, which are Claude's calls to the `wait` tool.
- It sends late results, the final results that follow an earlier running result.
- It ends each call that it stops.

Before you build it, confirm that your model is one that supports async tools.